claude.ai's Analytics dashboard (https://claude.ai/analytics/activity) lets a Claude Enterprise organization look at engagement and adoption data in the product, with no code to write. The Claude Enterprise Analytics API is the programmatic route to engagement and adoption data. Governance and auditing needs, which include individual user actions, raw activity events, and conversation content, are handled by the Compliance API instead of the analytics APIs.